**Why `hillclimb` results need fresh runs**

Searches with the Claude API skill's `hillclimb` command on tau2-bench retail showed that a prompt edit's gain on two runs may not last. With Claude Sonnet 5 at `low` effort in the first search, an edit scored 79.8% on two runs and 74.3% on three fresh ones. In the second search, which started from Claude Sonnet 5 at default effort, an accuracy edit went from 79.8% to 73.7%. Identical runs of a starting configuration differed by as many as 5 tasks in 57.